An analyst at a small investment club answers members' questions by hunting through saved tech articles and pasting the relevant ones into a prompt by hand. She wants that lookup to happen automatically.

Retrieval-augmented generation (RAG) does this: the program fetches relevant records and gives them to the model as context. The Claude Cookbook tutorial "How to build a RAG system using Claude and MongoDB", from March 2024, shows the sequence in Python. It accepts the user's query as a string. It turns the query into an embedding, a numeric representation of text, with the VoyageAI embedding model. It runs a vector search with that embedding to fetch relevant information from the MongoDB knowledge base. Finally, it submits both the query and the retrieved information to Claude, with `claude-opus-5-5` as the base model, to generate the response. VoyageAI supplies the embeddings, MongoDB does the retrieval, and Claude writes the answer.